`managedMcpServers`, the key for MCP servers an organization provides, is combined by name when Claude Code's managed setting `managedSourcesBehavior` is `"merge"` (v2.1.242 or later). Server names from every admin source are included, and when two sources set the same name, the higher source's whole entry applies. The `env` key follows its own rule: it merges per variable across admin sources under both `"first-wins"`, the default, and `"merge"`.